A podcast network's report shows less Claude spend for one show than the producers expected. The change log explains it. The show's claude.ai project got its budget label three weeks into the season, then lost it for several days during a cleanup before someone restored it.

That label is a project tag: a tag key such as `cost_code` with a value such as `CC-4410`. Usage counts toward the value that the project had when the usage occurred. The first three weeks came before the tag was set, so they aren't counted under it. The days without a value remain untagged in reports, and setting the tag again doesn't change that.

For future shows, the developer moves tagging ahead of kickoff, so each project has its tags before work starts. The Admin API for project tags, in beta for eligible Claude Enterprise organizations, lets the network's setup script do this.